A DevOps contractor sees permission errors at runtime from a newly generated database table in Anthropic's Long-Horizon Coding Agent Demo. The other resources work, and the failing one differs only in how its name begins.

ONBOARDING.md in the archived repository anthropics/riv2025-long-horizon-coding-agent-demo explains the cause. The IAM policies, which grant access to AWS resources, are scoped to `canopy-*`, matching Canopy, the app that the agent builds. Anything without that prefix gets permission errors at runtime, so all generated AWS resources must use the `canopy-` prefix. The guide's examples are:

```
canopy-projects-table
canopy-create-project
```

The CDK stack follows the same pattern and is named `canopy-app-stack`.

The contractor's fix is to rename the table so that it starts with `canopy-`, and to check the other generated resources in `canopy-app-stack` for the same omission.